To judge whether search engines can crawl a site properly, an audit can review robots.txt configuration, the presence and accuracy of the XML sitemap, canonical tags, and how noindex and nofollow are used. To find structured-data opportunities, it can look for pages suited to schema markup such as FAQ, HowTo, Product, Article, Organization or Breadcrumb. Claude is told to run both reviews by the `/seo-audit` skill of the marketing plugin in Anthropic's anthropics/knowledge-work-plugins repository.